Oskar generates the file list for his billing team's refund procedure with a script. It skips the main instruction file, because that address already appears at the top of the entry, and it adds a logo from a neighbouring folder.

The MCP Skills Extension for the Model Context Protocol (SEP-2640, created 2026-04-23, Final status) allows neither choice. A skill's `resources` array MUST be complete, listing every file exactly once. That includes an item matching the skill's top-level `uri`, which carries the digest and size of `SKILL.md` itself. Each listed `uri` MUST be the `SKILL.md` or a file within the skill's directory, so the outside logo cannot be listed. The corrected array, digests abbreviated:

```json
"resources": [
  {
    "uri": "skill://acme/billing/refunds/SKILL.md",
    "digest": "sha256:b2c3d4e5...",
    "size": 3871
  },
  {
    "uri": "skill://acme/billing/refunds/examples/email.md",
    "digest": "sha256:c3d4e5f6...",
    "size": 962
  }
]
```